A plugin author moves her evaluation runs to an old build server. On her laptop they work, but on the server the run is refused before anything starts, with a message about a version number. She suspects her plugin at first.

The cause is the server's git. Claude Code 2.1.283 (September 25, 2026) changed `claude plugin eval` to require git 2.31 or later when git is installed. A run on an older git is refused, and the message names the version. The requirement is conditional, since it applies to machines where git is installed.

She upgrades git on the server to 2.31 or later and runs `claude plugin eval` again. Her plugin's code needs no change for this error.